A developer building a chess coaching app wants the strongest possible commentary on each move, with no pause for reasoning before the answer appears. She sets the effort dial to its top value, turns thinking off, and every request fails.

Claude Platform doesn't allow that pairing on Claude Opus 5, Claude Sonnet 5.5 or Claude Haiku 5.5. With thinking off, these three models work only at `high` effort or lower. A Claude API request that turns thinking off and sets `output_config.effort` to `xhigh` or `max` gets a 400 `invalid_request_error`.

If an answer with no up-front thinking matters most, she should cap effort at `high`. For Claude Opus 5, the relevant request fields are:

```json
{
  "model": "claude-opus-5",
  "thinking": {"type": "disabled"},
  "output_config": {"effort": "high"}
}
```

Claude Haiku 5.5 also takes `"disabled"`, while Claude Sonnet 5.5 turns thinking off with `"between_tools"`.